**Q: I sent an answer to an MCP elicitation in Bedrock Managed Agents and the API echoed my event back. That means it was applied, right?**

Not necessarily. In the Claude Managed Agents beta on Amazon Bedrock, the response to a send-events request holds the `user.mcp_elicitation_response` event for every answer, including one the service did not apply. The echo alone proves nothing about whether your answer took effect.

The event list is the place to check, because it holds only the answer that the service applied. One case where an answer goes unapplied is after a `user.interrupt` reaches the thread: the interrupt ends the tool call behind the `agent.mcp_elicitation` event with an error result, and the service applies no answer after that.